**Your machine or your repository: where a Claude Code plugin lives**

Running `claude plugin init` serves you across all your projects on one machine, because the scaffolded plugin lands in your personal skills directory, `~/.claude/skills/`. Reaching everyone who uses a particular repository takes a different location. Recreate the same layout by hand inside the project, manifest included, so that `.claude-plugin/plugin.json` exists in the plugin's folder. That folder is `<project>/.claude/skills/<name>/`. Claude Code loads it when its conditions for repository-shared plugins are met.